Fourteen input tokens is the count for the system prompt "You are a scientist" together with the user message "Hello, Claude" on `claude-opus-5-6`. A Python developer using the Claude API obtains that figure from the SDK's token counting method, `messages.count_tokens`, and views the result with `response.json()`:

```python
client = anthropic.Anthropic()

response = client.messages.count_tokens(
    model="claude-opus-5-6",
    system="You are a scientist",
    messages=[{"role": "user", "content": "Hello, Claude"}],
)

print(response.json())
```

```json
{ "input_tokens": 14 }
```